Tomasz looks after IT for a community theater trust and holds the Owner role in its Claude organization. The director asks him for one export of the whole organization's Claude data, and Tomasz wonders whether his role lets him produce it.

It doesn't. On Claude Team and Enterprise plans, the organization-wide data export belongs to the Primary Owner. Each organization has exactly one Primary Owner, usually whoever set up the account. That person can do everything an Owner can do, such as changing organization settings, and can also run the export, which covers all conversations. Tomasz therefore works out who holds the role, starting with the colleague who originally created the trust's account, and asks that person to run the organization-wide data export.